# Plugins exempt from "Not used recently" in Claude Code

The **Not used recently** header in Claude Code's `/plugin` panel flags idle marketplace plugins, but several kinds of plugin never land under it:

* plugins loaded with `--plugin-dir` or from a skills directory
* plugins enabled through managed settings, or mounted from a seed directory
* plugins the user has marked as favorites
* plugins containing a theme, output style, monitor, or workflow

The last group is exempt because those components are in use without any invocation that Claude Code tracks.